# Writing a retry policy for sessions that run workflows

Generic HTTP wrappers often resend failures and trust successes. With a workflow run open in Claude Managed Agents (beta), each request type needs its own rule. A workflow run is one execution of a program that an agent wrote to coordinate many agent threads.

| Request | Response | Rule |
| --- | --- | --- |
| Tool result | 400 | Find the call's thread in the thread list. If it is `terminated`, the result was late, so drop it. |
| Tool confirmation | 200 | Don't conclude that the tool ran. Late confirmations return 200. |
| Session update with `agent` | 400, `"workflow_run_open"` | Hold it until every run has `workflow_run.status_ended`. |
| Archive or delete the session | Might be 400, even when `idle` | Ask the agent to stop its runs or wait for them to end, then resend once the session is `idle`. |

Two of these requests fail as a unit. An update that pairs `agent` with another field such as `budget` is rejected whole, so keep `agent` apart. An events request is likewise refused entirely when one event is refused. After the server archives a thread, a result for its call has no effect and can return 400, taking any batched events with it. This Python SDK loop isolates each result:

```python
for call_id, text in finished_calls:
    try:
        client.beta.sessions.events.send(
            session_id,
            events=[
                {
                    "type": "user.custom_tool_result",
                    "custom_tool_use_id": call_id,
                    "content": [{"type": "text", "text": text}],
                },
            ],
        )
    except anthropic.BadRequestError as error:
        print(f"Result for {call_id} refused: {error.message}")
```

Here `finished_calls` is your own list of event IDs and outputs. The thread-list check from the first row belongs in the `except` branch.